Until an admin changes the default, sign-in to an organization from Claude for Microsoft 365 in Excel, PowerPoint, Word, and Outlook is disabled. The control lives on the Office Agents page, reached on claude.ai through Organization settings and then Products once the right organization is selected. Organizations on Bedrock enter one more value there, "IAM role for the Microsoft 365 add-in", before choosing "Save changes". The switch to turn on is labeled "Allow sign-in from the Claude add-in".